`configs` and `default_config` control which tools are active in the prebuilt agent toolset of Claude Managed Agents (`agent_toolset_20260401`), where all tools are on by default. An entry in `configs` names one tool and can turn it off:

```
configs:[{"name":"web_fetch","enabled":false}]
```

`default_config` sets the starting state for the whole toolset. Setting `default_config:{"enabled":false}` turns everything off, and each tool the agent should keep is then switched back on with `enabled:true` in its own `configs[]` entry. The result is an allow-list.